From 610 to 720: that is how the input count moves between the two requests of a `get_weather` example run on `claude-opus-5-6`. The follow-up request repeats the tool definition and the user's question, then adds Claude's tool call and the tool's result, and it is billed for all four. The figure to watch is `input_tokens` in the `usage` object of each Claude Messages API response.

```json
"usage": { "input_tokens": 720, "output_tokens": 41 }
```